"Should I ask for the connection status myself, or wait to be told when it changes?" Devendra, who maintains a meeting client for a telesales team, could not decide. The Windows Meeting SDK service-quality guide in the Zoom plugin for Claude does both in one C++ class, `QualityMonitor`.

The first approach is on demand: `CheckQuality()` queries the local user's video and audio connection quality whenever his code calls it. The second is real time: the class overrides the `onUserNetworkStatusChanged` callback, which delivers quality updates for all users and not just the local one.

```cpp
void CheckQuality();   // on-demand query

void onUserNetworkStatusChanged(
    MeetingComponentType type,
    ConnectionQuality level,
    unsigned int userId,
    bool uplink
) override;            // real-time callback
```

Devendra can call `CheckQuality()` for a snapshot of his own user's status and let the callback report trouble for any participant.